**Q: My cash account never equals what the bank says, and I'm not sure what I'm supposed to be hunting for. How does Anthropic's finance plugin approach it?**

Its reconciliation skill starts by taking the bank statement balance as of period end and the general ledger (GL) cash balance as of the same date. You then look for three kinds of item. Outstanding checks have been issued but have not cleared at the bank. Deposits in transit are recorded in the GL but not yet credited by the bank. The third kind is bank charges, interest or adjustments that the GL does not yet show. The last step reconciles both sides, bank and GL, to an adjusted balance.